Removing a stale, locally sideloaded Claude for Office manifest means knowing where the operating system keeps it. Windows admins will find no file for an individual add-in; the entry is a registry value under `HKCU:\SOFTWARE\Microsoft\Office\16.0\Wef\Developer`. Mac admins look instead in the `Documents/wef` folder of each Office app, where the manifest is a file matching `<addin-id>.manifest-*.xml`. Both locations are documented in the `debug` command of Anthropic's claude-for-msft-365-install plugin.